A page of federation rules from the Claude API uses a page size of 20 unless you choose another. Any size from 1 to 100 is allowed, so an organization with more than 100 rules needs several requests to read them all. The setting that controls this on `GET /v1/organizations/federation_rules` (List Federation Rules) is the optional `limit` query parameter. Calls require an `org:admin` OAuth access token and do not work with an Admin API key.